# Worked example: four MCP tool results on their way to Claude

The TypeScript client in the Model Context Protocol (MCP) "Build an MCP client" tutorial rewrites every tool result into blocks for the Anthropic Messages API. Four sample results show which rule applies when.

**Result 1: a sentence and a PNG chart.** The `text` block is emitted as `{ type: "text", text: block.text }`. The `image` block has the `mimeType` `image/png`, one of the four types that the Messages API accepts (`image/jpeg`, `image/png`, `image/gif`, `image/webp`), which the client keeps in a set named `SUPPORTED_IMAGE_TYPES`. It becomes:

```typescript
{
  type: "image",
  source: { type: "base64", media_type: "image/png", data: block.data },
}
```

**Result 2: a chart in BMP format.** The type `image/bmp` is absent from the set, so no image block is produced. The client substitutes the text `[unsupported result type: image]`.

**Result 3: a `resource` block holding a page of notes.** The test `"text" in block.resource` succeeds, and Claude gets a plain text block, `{ type: "text", text: block.resource.text }`.

**Result 4: no content blocks, with `structuredContent` set to `[{ "city": "Oslo" }]`.** Structured content is data that an application can consume directly. The client looks for a non-empty text block with this expression:

```typescript
result.content.some((block) => block.type === "text" && block.text !== "")
```

It finds none, so it sends `{ type: "text", text: JSON.stringify(result.structuredContent) }`, and Claude reads `[{"city":"Oslo"}]`.

Two variations clarify that last rule. Had Result 1 also carried `structuredContent`, its sentence would have satisfied the check and no JSON would be added. Had Result 3 carried it, the JSON would be appended after the notes, because the check inspects the original MCP blocks and a `resource` block is not of type `text`.